An engineer maintains a Go service that copies Claude API results into a library catalog database. The sync logic treats two cases differently: a value explicitly sent as null clears the column, while a value that never arrived leaves it untouched. She has been parsing the response body a second time into a generic map just to tell them apart.

With the Anthropic Go SDK, the second parse is unnecessary. Response structs have a `JSON` field holding metadata for each property, and `.Raw()` on that metadata returns the raw JSON value. A `null` gives `"null"`, equal to the constant `respjson.Null`. An omitted field gives `""`, equal to `respjson.Omitted`. A present number 1 gives `"1"`.

For an example struct `res` unmarshaled from `{"owners": 1, "name": null}`:

```go
res.JSON.Owners.Raw()                  // "1"
res.JSON.Name.Raw() == respjson.Null   // true
res.JSON.Age.Raw() == respjson.Omitted // true
```